Two weaknesses can creep into a sales account brief: it reads like a generic company profile, or its openers rest on evergreen facts. In Claude Cowork, each has a fix in the prompt. Spelling out the wanted sections, such as "what they do, what's changed, where we fit, three openers", sets the structure from the start. Adding a time window like "in the last quarter" directs Claude to recent filings, hires and news, giving the openers a live trigger.